**Components of the Corporate Legal plugin**

The Corporate Legal plugin in the Claude marketplace has a listing that shows seven included components: ai-tool-handoff, board-minutes, closing-checklist, cold-start-interview, customize, deal-team-summary and dataroom-watcher. Each one appears under the heading "What's included" with a short description of its job, such as drafting meeting minutes (board-minutes) or reporting what is blocking a deal's close (closing-checklist).